If your Microsoft Foundry portal offers **Model catalog** in the left pane and a **My assets** group containing **Models + endpoints**, you are looking at the classic layout. Use the first to locate and deploy Claude models, and the second to view deployments and their endpoint details. Instructions that mention **Discover** > **Models** or **Build** > **Models** describe the new layout instead. Which one you get depends on the **New Foundry** toggle: off means classic, and on means new.